**Q: Before I let Claude touch payroll through Check, I want to try it out and limit what it can do. My understanding is that there's a test endpoint and a way to restrict access. Correct?**

Yes on both counts. The Check server in the Claude marketplace, which connects Claude to the Check Payroll API, has a separate sandbox endpoint available for safe testing. For scoped access it supports two controls. One is a read-only mode. The other is per-toolset filtering: the listing describes over 270 tools across 18+ toolsets, and access can be filtered toolset by toolset.